**`CLAUDE_CODE_ENHANCED_TELEMETRY_BETA` per policy**

`CLAUDE_CODE_ENHANCED_TELEMETRY_BETA`, the client variable that Claude Code traces require, can be set group by group in the Claude apps gateway's managed policies. Give it `1` only in policies whose groups you want traced. A policy that omits it inherits the value from the `match: {}` catch-all policy, if that policy sets one. A value of `0` keeps a group's clients from sending traces even when a developer sets the variable locally:

```yaml
env:
  CLAUDE_CODE_ENHANCED_TELEMETRY_BETA: "0"
```